Three steps in the Claude Console fix where a new workspace keeps data at rest and runs endpoint processing:

1. Open `platform.claude.com/settings/workspaces`.
2. Click **Create workspace**, which leads to `platform.claude.com/settings/workspaces/new`.
3. Type a name, confirm the **Workspace geo** value, then click **Create workspace**.

The only workspace geo currently offered is `"us"`, and the choice is permanent once the workspace exists. Customers of Claude Models on Google Cloud (Anthropic managed) won't see the **Workspace geo** field in step 3, since the setting is not configurable for them.